A streaming company has hired a new engineer, and Yuki, the platform lead, has to place him in the right group with the right level of responsibility. She also wants that group tied to its alert chain.

PagerDuty organizes this through teams. In the pagerduty-api skill of Anthropic's claude-tag-plugins repository, `PUT /teams/{id}/users/{uid}` adds a user to a team and `DELETE` on the same path removes one. The PUT body sets a role, which is `manager`, `responder` or `observer`:

```json
{"role":"responder"}
```

Yuki can verify the result with `GET /teams/{id}/members`, which lists members along with their role. For the alert chain, `PUT /teams/{id}/escalation_policies/{eid}` associates an escalation policy with the team, and `DELETE` on that path dissociates it.